Tunnel encryption in Claude Enterprise ends at your proxy, where each request through the MCP tunnel is decrypted before being forwarded to an MCP server. Whether the remaining hop is encrypted depends on the route's scheme. It stays unencrypted when the route begins with `http://`. To encrypt it, add the needed certificate authority (CA) setting in the proxy settings and use `https://` routes.